# Worked example: moving a lint hook into a Claude Code plugin

A developer has a hook in `.claude/settings.json` that lints files after Claude changes them, and wants it in a Claude Code plugin named `my-plugin`. The steps are identical for hooks kept in `.claude/settings.local.json`.

From the project root, she creates the hooks directory:

```bash
mkdir -p my-plugin/hooks
```

She then creates `my-plugin/hooks/hooks.json` and pastes in the `hooks` object from the settings file. No translation is needed, since both files use the same format:

```json
{
  "hooks": {
    "PostToolUse": [
      {
        "matcher": "Write|Edit",
        "hooks": [{ "type": "command", "command": "f=$(jq -r '.tool_input.file_path') && npm run lint:fix -- \"$f\"" }]
      }
    ]
  }
}
```

This `PostToolUse` hook runs the linter on each file that Claude writes or edits.

She starts a session with `claude --plugin-dir ./my-plugin`, asks Claude to edit a file, and the linter runs two times. Plugin skills and agents get the plugin name as a prefix, but hooks don't. A hook defined in both the settings file and `hooks/hooks.json` therefore runs twice whenever its event fires.

Deleting the `hooks` object from the settings file ends the duplication, but she holds off until the plugin loads without the `--plugin-dir` flag. At that point she also deletes the skill, agent, and command files she copied out of `.claude/`, except agent files that set fields plugin agents ignore. She would skip this cleanup altogether if she also worked somewhere a repository plugin doesn't load, for example a `claude -p` run in a CI checkout that was never trusted.